A head of customer operations understands in principle what an agent can do, and she now wants to put one together for her own kind of work. She has no time to build integrations first.

The breakouts in the Claude Agent SDK workshop suit her goal. They sit in `02-breakouts/` of the anthropics/agent-sdk-workshop repository, which is built on the Python SDK (claude-agent-sdk-python). The breakouts provide pre-built libraries of tools and sub-agents, and attendees assemble these into an agent for the use case they choose. Examples include customer-support, account-intelligence and sre-agent.

Her work in the session is to pick tool categories and sub-agents from lists, write the prompt, run the agent and observe the result. The two skills the breakouts teach are composition and prompt engineering. The tools return local mock data, so her company's real systems are not connected.